Must you produce the proxy's server certificate if you supply the certificate authority (CA) for a Claude Enterprise MCP tunnel? Not necessarily, because the tunnel stack's setup component can issue and renew it for you. The CA itself is different: whenever you use your own certificates, creating it is your job. The server certificate stops being optional in two cases, namely when the CA key must stay out of the deployment and when you deploy with `kubectl apply` or Kustomize.